# Code review: adding progress output to a Claude Code workflow

The file under review is a saved Claude Code dynamic workflow, a JavaScript script that orchestrates subagents. The author added progress reporting to the `audit-routes` workflow.

```javascript
export const meta = {
  name: 'audit-routes',
  description: 'Audit every route handler for missing auth checks',
}

log(`Audit started at ${Date.now()}`)

phase('Discover')
const found = await agent('List every .ts file under src/routes/.', {
  schema: { type: 'object', required: ['files'], properties: { files: { type: 'array', items: { type: 'string' } } } },
})

phase('Audit')
const audits = await pipeline(found.files, file =>
  agent(`Audit ${file} for missing authentication checks.`, { label: file }),
)

return audits.filter(Boolean)
```

**Core structure: approved.** It follows the typical shape. The `meta` block comes first, one agent lists the files against a schema, `pipeline()` audits each file with the filename as its `label`, and the script returns the filtered results.

**Blocking: `Date.now()`.** This call throws inside a workflow script, as do `Math.random()` and a no-argument `new Date()`. Claude Code blocks them so that a relaunched run makes the same `agent()` calls. Pass the timestamp in through `args`:

```javascript
log(`Audit started at ${args.startedAt}`)
```

The `args` global holds the input given at invocation and is `undefined` when none is supplied, so callers must now provide it.

**`log()` and `phase()`: used correctly.** `log()` displays its message above the phases. Each `phase()` call groups the agents that follow under its title in the progress view.

**Note for later.** If you add `phases` to `meta`, the entries must use exactly `Discover` and `Audit`. A `phase()` title that has no entry is given a progress group of its own.

**Before merging.** Run the workflow once, because Claude Code reports a syntax error in the body when the workflow runs.